While estimating a project, a solutions architect needs to know which parts of a Claude browsing agent a team writes and which parts come with the library. The Browser Toolset Quickstart in anthropics/claude-quickstarts shows the split.

Its example driver implements five tools. `navigate` goes to a URL and returns once the document is parsed. `read_page` reports headings, links, buttons and form controls, each labeled with a `ref_N` reference. `left_click` clicks by ref or by coordinate. The last two are `get_page_text` and `wait`. The driver also provides the `browser_state` report of its one tab.

The Anthropic SDK supplies the rest: the tool schemas, the URL checks that wrap the developer's policy, the refusal of tools the driver doesn't implement, and the tool runner.